**Q: I flipped on the network and MCP locks in Claude Code. Now sandboxed commands can't reach anything, but MCP servers aren't blocked. What gives?**

Both symptoms point to missing allowlists, and the two locks react in opposite ways. With `allowManagedDomainsOnly` on and an empty managed domain list, all sandboxed outbound traffic is blocked. `allowManagedMcpServersOnly` blocks servers only when an `allowedMcpServers` list exists in a managed source or in parent-supplied settings, meaning those a host app passes at launch. Put your organization's lists beside the locks:

```json
{
  "allowManagedMcpServersOnly": true,
  "allowedMcpServers": [{ "serverUrl": "https://mcp.internal.example.com/*" }],
  "sandbox": {
    "network": {
      "allowManagedDomainsOnly": true,
      "allowedDomains": ["github.com", "*.npmjs.org"]
    }
  }
}
```